Which price table was applied to a model's most recent request? With Claude Code v2.1.246 or later, a `ModelUsage` entry in the Python Agent SDK's `ResultMessage.model_usage` can answer that. A `modelPricing` table is reported as `managed`, list price as `list`, and a model ID that matched neither as `unknown`. The answer lives in `costBasis`, a key that can be missing and that the TypedDict leaves undeclared, which makes `.get()` the way to access it.

```python
def unpriced_models(message):  # message is a ResultMessage
    usage = message.model_usage or {}
    return [name for name, entry in usage.items() if entry.get("costBasis") == "unknown"]
```